If Claude runs `ls` or fetches a page from a preapproved documentation domain with `WebFetch` while it is planning, your `canUseTool` approval callback won't be invoked. Turning the auto mode classifier's review on or off makes no difference for these calls. In the Claude Agent SDK, read-only shell commands and those `WebFetch` calls run directly under the `plan` permission mode.